# Briefing: Checks Before Releasing a Zoom Web Meeting App

Five items from the zoom-meeting-sdk-web skill (partner-built Zoom plugin, anthropics/knowledge-work-plugins) affect how an app built on the Zoom Meeting SDK for Web is released.

**Whose meetings the app joins.** According to the skill, from March 2, 2026 onward, authorization is required for apps that join meetings outside their account. Two options exist. The App Privilege Token (OBF) is recommended for bots, and the ZAK token serves host operations. Each is a field of `ZoomMtg.join`:

```javascript
ZoomMtg.join({
  ...
  obfToken: 'your-app-privilege-token'
});

ZoomMtg.join({
  ...
  zak: 'host-zak-token'
});
```

**Video quality.** Chrome, Firefox, Safari, Edge, iOS and Android can all receive 720p video. All six can send it as well, provided that SharedArrayBuffer, a browser capability enabled by HTTP headers, is available.

**Zoom for Government (ZFG).** A ZFG deployment either installs the dedicated npm package, shown in the skill as `"@zoom/meetingsdk": "3.11.2-zfg"`, or configures the ZFG endpoints manually.

**China CDN.** The library location is changed with `ZoomMtg.setZoomJSLib('https://jssdk.zoomus.cn/{VERSION}/lib', '/av')`, and that call has to come ahead of `preLoadWasm()`.

**Where `preLoadWasm()` runs.** Zoom's official React sample calls it at the top level of the module, outside the component. The skill classes this as a module-scope side effect that may cause issues with server-side rendering (SSR). An app that keeps the module-level call and also uses the China CDN needs the `setZoomJSLib` line above it. The same sample contains no React lifecycle hooks such as `useEffect`, and the skill explains that the SDK's `leaveOnPageUnload` option handles cleanup.